**Q: I already have a nightly Claude Code cloud task. What are the clicks to make it callable over HTTP too?**

Add an API trigger to the scheduled task (research preview) on the web:

1. At claude.ai/code/routines, click the task, open the menu next to its name and select **Edit**.
2. In the **Trigger** row, click **+** and select **API**.
3. Copy the **Fire URL**, the endpoint you will POST to.
4. Click **Generate token** and copy the token immediately.

The token is shown once and can't be retrieved later, so store it somewhere secure, such as your alerting tool's secret store. The trigger takes effect as soon as the token is generated, and you don't need to click **Save changes**.